Cowork **Global instructions** and the **Instructions for Claude** section of Personal preferences are account-level settings, shared across every organization a user belongs to. On Claude Enterprise they stay under Anthropic's key even when an organization uses customer-managed encryption keys (CMEK). Account data for the organization's users is outside CMEK too, including names, email addresses, profile pictures and device names.